**Blocking every env file except the template**

Devon's web project has several environment files, plus a `sample.env` template that he wants Claude Code to read when it updates the setup guide. He has been listing each real file by name to keep Claude out, and he forgets new ones.

A `!` negation in a Claude Code deny rule replaces that list. A `Read` or `Edit` deny or ask pattern that starts with `!` is a gitignore negation. It carves the paths it matches out of the `path` or `./path` rules (those relative to the current directory) listed before it in the same source. In one settings file's `deny` list, Devon writes these rules in this order:

```text
Read(*.env)
Read(!sample.env)
```

Every file whose name ends in `.env` is now blocked at any depth, except files named `sample.env`. Order matters: a `!` rule listed first carves nothing out.